A developer at a logistics firm has a 200-page annual report and wants Claude to answer staff questions about it from the report's own text. The approach that fits is retrieval-augmented generation (RAG), which finds the passage relevant to a question and hands it to Claude along with that question.

A RAG pipeline has six steps:

1. Chunk the source text into manageable pieces.
2. Generate an embedding, a list of numbers representing the text, for each chunk.
3. Store the embeddings in a vector database.
4. Embed the user's query with the same embedding model.
5. Find the stored embeddings most similar to the query embedding.
6. Build a final prompt that combines the question with the retrieved chunk.

With these steps in place, Claude answers from the firm's report and is not limited to its general training knowledge.